**Turning off prompt suggestions and the preselected theme in Claude Code**

New users going through Claude Code's first-run setup find "Auto (match terminal)" preselected as the theme from release 2.1.326, where Dark mode was selected earlier. People who use the VS Code extension and do not want prompt suggestions gained a way to switch them off in that release as well. The setting for this is `claudeCode.promptSuggestions`.